An engineering manager at a game studio keeps a spreadsheet in which she guesses what Claude's pull request fixes cost, based on how many commits it pushed. Her director now wants two numbers: one for the rendering engine's repository and one for the whole studio.

PR Steward, the Claude feature that pushes those commits to address review feedback and attempts to fix failing checks and merge conflicts, reports both figures itself. For the rendering engine, she goes to **Organization settings > Claude Ship** and clicks **Edit** beside the repository, and the dialog shows that repository's estimated spend on PR Steward. For the studio, she opens claude.ai/analytics/pr-steward, which shows the organization's estimated total over the last 30 days.

Both numbers are estimates, so she labels them that way in her report, and she notes that the organization total covers a 30-day window.